Beatriz runs an internal tool with a model picker that can switch models partway through a session. When she added an id that the installed Claude Code command-line program did not know, the switch was refused as unrecognized.

Her tool is built on the TypeScript Claude Agent SDK and makes the switch with `setModel()`. Version 0.3.268 changed how that method treats an id that the CLI doesn't know locally. Instead of refusing the id as unrecognized, it confirms the id with the API the first time a session uses it.

Moving to version 0.3.268 or later removes the need to limit her picker to ids that the CLI already knows. The check with the API happens on first use within a session.